# Annotated Listing: A Product Description Generator on the Claude Messages API (Python)

A shop's back-office script asks `claude-opus-5-6` for one description without streaming. The listing needs the latest version of the Anthropic Python SDK.

```python
import anthropic

client = anthropic.Anthropic()

try:
    client.messages.create(
        model="claude-opus-5-6",
        max_tokens=1024,
        messages=[{"role": "user", "content": "Describe a ceramic teapot."}],
    )
except anthropic.EnforcedSpendLimitReachedError as e:  # A
    print("Spend cap hit:", e.api_message)
except anthropic.RateLimitError as e:  # B
    print("429, request", e.request_id)
except anthropic.APIConnectionError:  # C
    print("No response received")
except anthropic.APIStatusError as e:  # D
    print(e.status_code, e.type, e.error_code, e.details)
```

**A.** This class stands for a single error code, `enforced_spend_limit_reached`, which signals the monthly spend cap. `e.api_message` holds the text that the API put in `error.message`.

**B.** `RateLimitError` corresponds to HTTP status 429. Because the Messages API delivers the spend cap error with a 429 as well, swapping A and B would send that error here. In the order shown, B sees only the remaining 429 responses. `e.request_id` is the error's `request_id`.

**C.** A timeout or a network failure yields no error response at all, and the SDK raises `APIConnectionError`. This branch has a limit if the script later switches to streaming: a connection lost partway through a stream produces no error event, and this branch might not catch it.

**D.** Every error response that A and B didn't claim ends up here. The four printed values are the HTTP status, `error.type`, `error.details.error_code` and the full `error.details` object. The last two exist only on some errors, so the script can't count on a code being present.